**`active` and `draining` records need the account team**

Past use by a workspace, not current attachment, is what blocks deletion of an External Storage, the record Anthropic holds for your customer-owned bucket in Enterprise Frontier Safeguards (beta). With every workspace detached, such a record still shows `active` or `draining`, and your Anthropic account team is who to contact about it. A delete request sent through the Claude Admin API in this state fails with `error.details.error_code` set to `external_storage_in_use`.